**Enterprise Frontier Safeguards rollout timing**

Enterprise Frontier Safeguards (EFS) rolls out in phases, beginning in Fall 2026. EFS is the Anthropic offering that pairs automated safety monitoring with an option to hold retained monitoring data in cloud infrastructure the customer controls. To smooth the transition to EFS, eligible customers receive a limited-time option to use zero data retention (ZDR) with Claude Fable 5.2, Claude Fable 5.1, and Claude Fable 5 for their own internal business applications.